**Transcript mode in Claude Code fullscreen rendering**

Fullscreen rendering is a research-preview display mode of the Claude Code CLI that draws on the terminal's alternate screen buffer, as `vim` does. Because the conversation never enters native scrollback, the terminal's `Cmd+f` and tmux search cannot find anything in it. Transcript mode is the built-in way to read back through it. `Ctrl+o` toggles between the normal prompt and transcript mode, where the keys follow `less`:

| Key | Movement |
| :- | :- |
| `j` / `k` or `↑` / `↓` | One line |
| `Ctrl+u` / `Ctrl+d` | Half a page |
| `Ctrl+b` / `Ctrl+f` or `Space` / `b` | A full page |
| `{` / `}` | Previous or next prompt |
| `g` / `G` or `Home` / `End` | Top or bottom |
| `Ctrl+o`, `Esc`, or `q` | Back to the prompt |

Search opens with `/`. Type to find matches, then press `Enter` to accept, or `Esc` to cancel and restore your scroll position. After the search bar is closed, `n` jumps to the next match and `N` to the previous one.

Two more keys move the text out of the app. `[` writes the full conversation, with all tool output expanded, into native scrollback, where `Cmd+f`, tmux copy mode and any other native tool can search or select it. A long session may pause for a moment during the write. That state lasts until `Esc` or `q` exits transcript mode and fullscreen rendering returns, and the next `Ctrl+o` starts fresh. `v` saves the conversation to a temporary file and opens it in `$VISUAL` or `$EDITOR`.